**Q: I assumed I'd need to connect our support and analytics tools before the synthesize-research skill is any use. Can it work without them?**

It can. The synthesize-research skill in Anthropic's product-management plugin accepts research from any combination of inputs, and two of them need no connected tool: pasted text (interview notes, transcripts, survey responses, feedback) and uploaded files.

Four more inputs apply only if the tool is connected. A knowledge base can be searched for research documents, interview notes and survey results. A user feedback tool supplies recent support tickets, feature requests and bug reports. Product analytics provides usage data, funnel metrics and behavioral data. Meeting transcription brings in interview recordings, meeting summaries and discussion notes.